**Worked Example: One Renewal Meeting with the Endgame Plugin for Claude**

The Endgame plugin, found in the Claude marketplace, puts a user's Endgame customer and prospect context to work on tasks that include preparing for meetings, writing follow-ups and reviewing calls. This example follows a renewal meeting through three of the plugin's skills, using the jobs that the marketplace listing assigns to each.

*Before the meeting.* A GTM (go-to-market) user asks for a pre-read and wants to know who will attend. Both requests belong to meeting-prep, which is meant for prepping for a meeting, getting a pre-read and identifying attendees. Renewals are one of six meeting types it prepares a user for; the others are customer, prospect, partner, implementation and internal account meetings.

*After the meeting.* The user now needs a recap, a follow-up email and a list of action items. These requests match meeting-follow-up, which also lists a CRM (customer relationship management) update among its uses. The skill generates source-backed follow-up after customer, prospect, renewal, implementation, partner or internal account meetings.

*Looking back at the call.* If the renewal took place as a call, the user can ask for a call review. The call-review skill works from transcripts, recordings, summaries, CRM and account context. Its range covers customer, prospect, partner, renewal, implementation, support and sales calls.

The lists of conversation types differ slightly. Internal account meetings are named for meeting-prep and meeting-follow-up, whereas support and sales calls are named for call-review.